The quoting chain in Anthropic's Claude for Manufacturing plugin models the part in Autodesk Fusion when an RFQ (request for quotation) arrives as a drawing. It builds from the drawing's dimensions, tolerances and notes, then presents the model, its reading of the tolerances and the operation list for the user's approval. After a yes, it derives setup hours and cycle time for each operation. Those come from the CAM (computer-aided manufacturing) toolpath where the plant's cutting data is on file, and from the part's features otherwise. If Fusion is unavailable, the chain still runs on a lower-ranked estimating basis and states that it did.